**If I hook Salesforce up to Claude Cowork, Claude is limited to whatever my own account can see, right?**

Yes. Connectors in a Claude Cowork plugin respect existing permissions, so Claude sees what the user sees.

They are two-way integrations, which means Claude can both read from and write to the connected system. Connectors are built on MCP, the Model Context Protocol, a universal standard for connecting AI applications to external data and tools. Besides Salesforce, the systems they reach include Slack, BigQuery, Docusign, Jira and Google Workspace, along with a growing directory of others.